Two requests reach Jonas, the marketing coordinator at a bicycle retailer. The store manager asks how the latest emails did, and the owner wants a regular overview of all marketing activity each week.

Each request matches a different slash command in the ActiveCampaign plugin for Claude. For the manager:

```
/campaign-report
```

This generates a performance report for recent email campaigns, with metrics, trends and recommendations. For the owner:

```
/weekly-digest
```

This generates a weekly marketing digest that summarizes activity across campaigns, automations, contacts and deals.

The difference is breadth. `/campaign-report` concentrates on how recent email campaigns performed, while `/weekly-digest` spans four areas of the ActiveCampaign account, including deals and contacts.